A second-year design student, Priya, is about to ask Claude to review a plant-care app from her portfolio. She wants to gather everything beforehand so that the review fits her project.

The design-critique skill in Anthropic's Design plugin (repository anthropics/knowledge-work-plugins) lists three things that it needs from the user. The first is the design itself, given as a Figma URL, a screenshot or a detailed description. The second is context: what the design is, who it is for, and what stage it has reached, which is exploration, refinement or final. The third, a focus, is optional; the skill's examples are "Focus on mobile" and "Focus on the onboarding flow".

Priya can attach her screenshot, explain that it is a watering-reminder app for first-time plant owners at the refinement stage, and add "Focus on the onboarding flow" if that is the part she doubts.